Claude Fable 5.2 can pick up a conversation begun on an older model and read that model's thinking blocks, on the Claude API and, where offered, Google Cloud Vertex AI. The reverse fails. No model released before Claude Fable 5.2 reads the thinking blocks it writes, and that includes its direct predecessor, Claude Fable 5.1 (`claude-fable-5-1`).